Nobody at a small travel-itinerary company wants another key to look after, so the developer asks whether the one already sitting in their Azure vault can encrypt their Claude data. It can serve as a customer-managed encryption key (CMEK) for Claude Platform or Claude Enterprise on two conditions.

First, it must carry the organization tag `anthropic-org-<ORGANIZATION_UUID>=true`, where the placeholder is the Anthropic organization ID in lowercase, without the `org_` prefix. Verification fails when that tag is missing.

Second, it must be a supported Azure Key Vault type: 256-bit AES (`oct-HSM`, Premium vault), hardware-protected RSA (`RSA-HSM`, 3072-bit or larger, Premium vault), or software-protected RSA (`RSA`, 3072-bit or larger, Standard or Premium vault). The tag is added with `az keyvault key set-attributes`, which replaces the current key version's tags, so any worth keeping have to be listed again.